**Q: I have an Admin API key, so I assumed I could use it to register an OIDC issuer at `/v1/organizations/federation_issuers`. Is that the right credential?**

No. The Claude API's beta Create Federation Issuer endpoint (`POST /v1/organizations/federation_issuers`), which registers an issuer for workload identity federation, does not accept Admin API keys. It requires an OAuth access token carrying the `org:admin` scope. There are two ways to get one. You can log in with this command:

```bash
ant auth login --scope org:admin
```

Alternatively, the token can come from a workload identity federation rule. Whichever route you take, send the token in the `Authorization: Bearer` header of the request, and confirm that its scope is `org:admin`.